**I forgot to attach a vault when I started my session. Can I add `vault_ids` with a session update?**

No. In Claude Managed Agents (beta), vaults (the stores that hold your credentials) are attached through `vault_ids` only when a session is created. The field can't be set via session update, and an update request that sets it is rejected. The SDK docstring for the field says so directly: "Not yet supported; requests setting this field are rejected".

Since creation is the only point at which `vault_ids` is accepted, create a new session and pass the vault's ID there. In your application code, work out which vaults a job needs before you make the session create call.